**Q: Did Claude.ai change how it finds OAuth settings for MCP servers in early 2026?**

A: Yes, according to a draft deprecation announcement in Anthropic's anthropics/claude-ai-mcp GitHub repository. Effective January 8, 2026, Claude.ai no longer attempts path-aware authorization server metadata (`auth_server_metadata`) discovery for Model Context Protocol (MCP) servers that do not implement Protected Resource Metadata (PRM).

"Path-aware" means that Claude.ai appended the MCP server's path to the well-known metadata URL, producing an address like `/.well-known/oauth-authorization-server/v1/mcp`. PRM is the metadata through which a server can return an `authorization_servers` value naming its authorization server. The removal applies only when PRM is unavailable. Path-aware discovery still works from a URL that PRM provides.